# Design note: the network path of a sandboxed command in Claude Code

In Claude Code, Bash sandboxing restricts which websites and servers Claude's shell commands can reach. A component called the sandbox network proxy filters traffic by hostname. Three decisions determine who controls that path in an organization that deploys managed settings.

**Joining a corporate proxy.** On a network with a corporate proxy, set the `HTTPS_PROXY` or `HTTP_PROXY` environment variable to a URL that begins with `http://` or `https://`. The two proxies then work in sequence. The sandbox network proxy first checks the host against the allowed and denied domains, and it passes only allowed traffic on through the corporate proxy.

**Closing the developer's side route.** The sandbox keys `network.httpProxyPort` and `network.socksProxyPort` let a developer use a proxy port of their own, and traffic sent there skips the managed allowed and denied domains. One managed key prevents this:

```json
{
  "sandbox": {
    "enabled": true,
    "network": {
      "allowManagedDomainsOnly": true,
      "allowedDomains": ["git.example.com", "packages.example.com"]
    }
  }
}
```

With `allowManagedDomainsOnly` set to `true`, developers cannot change either port, `network.allowedDomains`, or `WebFetch(domain:...)` allow rules.

**Closing the repository's side route.** On Claude Code v2.1.285 or later, the same policy also makes Claude Code disregard loosening entries in a repository's `.claude` settings files for sandboxed commands. The network-related ones are port values in `httpProxyPort` and `socksProxyPort`, hosts from `WebFetch` allow rules, and list entries in `allowedDomains`, `allowUnixSockets` and `allowMachLookup`. The effect extends past networking to list entries in `excludedCommands` and `ignoreViolations`, and to write paths from `allowWrite`, `Edit` allow rules and `additionalDirectories`.